**Q: What did Anthropic say was the biggest payoff from its sales buying agent?**

Better leads for its sales reps, according to Carl Johnson, a sales development leader at Anthropic. The buying agent is a Claude-powered chat agent built on Claude Managed Agents (beta). It answers prospective customers' questions, recommends a plan, and passes larger or more complex deals to a human rep. In his September 30, 2026 article, "How Anthropic's sales team rebuilt inbound with Claude Managed Agents," Johnson called this the most impactful change and described three parts. Reps got more informed leads, they converted those leads into sales opportunities more often than with the old contact form, and the deals closed about five days faster.